A graduate student hid a couple of skills from a menu in Claude Code last month and now wants to see exactly what was saved. He searched `~/.claude/settings.json` and the project's `.claude/settings.json` and found nothing.

The file to open is `.claude/settings.local.json`, the local settings file. Claude Code's `/skills` menu writes there, under `skillOverrides`, the setting that hides or collapses a skill without editing its `SKILL.md`. He might find something like this:

```json
{
  "skillOverrides": {
    "format-citations": "off"
  }
}
```

Here `"off"` means that Claude doesn't see the skill and `/format-citations` is hidden from autocomplete, while `"on"` makes it visible again. The `skillOverrides` key is also valid in user, project and managed settings, but those aren't where the `/skills` menu saves its values.